Kwame's laptop has `GOOGLE_CLOUD_PROJECT` pointing at a hobby project, while his employer's Claude access sits in another project. He wants Claude Code to pick the work one.

His employer uses Claude Models on Google Cloud (Anthropic managed), the Claude API that Anthropic runs and customers reach through their Google Cloud project. In Claude Code v2.1.307 or later, `ANTHROPIC_GOOGLE_CLOUD_PROJECT` carries the project ID. Setting it is recommended though not required. When it is absent, Claude Code falls back to `GOOGLE_CLOUD_PROJECT`, which for Kwame would be the hobby project. So he sets it explicitly, using his employer's project ID:

```bash
export ANTHROPIC_GOOGLE_CLOUD_PROJECT=my-project-id
```

A related optional variable, `ANTHROPIC_GOOGLE_CLOUD_LOCATION`, determines the location in the request URL. Left unset, it is `global`.